Up to 5x faster identification of incidents is the result that Anthropic's LaunchNotes case study reports for site reliability engineering (SRE) teams. Those teams were working with a tool that joins GitHub, Jira, and Linear data to analysis by Claude in Amazon Bedrock. That tool is Graph, which LaunchNotes built as a developer productivity solution for engineering teams.